A data engineer is designing a database table that records every background job her agent finishes, and she needs to decide which columns may be null. Her service uses the TypeScript Agent SDK, where `SDKTaskNotificationMessage` reports that a background task completed, failed or was stopped.

Besides `type: "system"` and `subtype: "task_notification"`, six fields are always present and can be non-null columns: `task_id`, `status`, `output_file`, `summary`, `uuid` and `session_id`.

The others are optional: `run_id`, `tool_use_id`, `reason`, `task_type`, `ambient`, `duration_ms`, `resource_links` and a `usage` object with this shape:

```typescript
usage?: {
  total_tokens: number;
  tool_uses: number;
  duration_ms: number;
};
```

Some optional fields also depend on the SDK version. `resource_links` needs Agent SDK v0.3.257 or later, `reason` needs v0.3.273 or later, and the top-level `duration_ms` needs v0.3.334 or later. Those columns should allow nulls.